**Doesn't the Claude API's review case list show only the cases that are still open?**

No. The beta List Review Cases endpoint returns both open and closed cases unless you set `status`. It covers the review cases of every organization that your API key can reach, and by default the newest come first. To read one review case, use Get Review Case with the case's ID in the path:

```
GET /v1/compliance/review/cases
GET /v1/compliance/review/cases/{case_id}
```

If you call the first path without `status`, expect closed cases to appear in the results alongside the open ones.